**Q: There's a community-built MCP server for our maintenance software that people seem to like. If Claude for Manufacturing finds it during setup, will it just hide it from us?**

No, it is meant to be shown, with a warning. The connector options step of the plugin's `onboarding` skill, which reports connection routes for systems outside the four supported connectors, tells Claude to name any third-party or community MCP server it finds and label it "unofficial, not recommended".

The reason for naming it is so that nobody installs the server thinking it was checked. The step accepts a server as vendor-published only when it is on the vendor's own domain or linked from the vendor's own documentation, and it never recommends a third-party server.